**GDPval in Anthropic's Claude cost results: what kind of tasks, how many, and who grades them?**

GDPval is OpenAI's 2025 benchmark, published as "GDPval: Evaluating AI Model Performance on Real-World Economically Valuable Tasks." It asks for knowledge-work deliverables, which are graded against task rubrics. Anthropic ran 210 tasks from the released gold set on August 2, 2026, with a single attempt per task. A Claude model did the grading, and for that reason the absolute scores may differ from published GDPval results. Anthropic used this run, alongside WideSearch, DeepWideSearch and BrowseComp, to compare effort levels on Claude Fable 5, where `medium` matched the default effort's accuracy at lower cost.